Up to 2 years is how long Anthropic may keep the inputs and outputs of a chat or session that its automated trust and safety systems flag. Legal requirements are the other ground on which Claude API data may be kept. These two cases hold regardless of data handling arrangement, so they also apply to organizations that have HIPAA readiness or zero data retention (ZDR).